**`BetaManagedAgentsUnknownErrorObject` (Managed Agents, Amazon Bedrock, beta)**

`BetaManagedAgentsUnknownErrorObject` is one variant of the `error` field on a `session.error` event, the event that reports problems during a Managed Agents session on Amazon Bedrock. It represents an unknown or unexpected error during session execution and serves as the fallback variant. A client that does not recognize a new error code can match on `retry_status` and `message` alone.